**Q: Claude Code cloud session blocked by an "IP allowlist." Who fixes this, and how?**

An owner of your GitHub organization or enterprise does. Ask them to allow Anthropic's outbound IP addresses, then run your command again once the change is made.

The message appears when a Claude Code command that starts a cloud session, such as `/autofix-pr`, checks Claude's access to the repository on GitHub and the organization's IP allow list blocks that access. Claude Code stops before creating the session and shows:

```text
Your GitHub organization has an IP allowlist that is blocking Claude. Add Claude's IP ranges to your GitHub allowlist.
```